**How do I pause Claude Code Review on one repo without deleting it from our list?**

Open **Organization settings > Claude Ship** on claude.ai, find the repository in the **Repositories** table, click **Edit** on its row, and turn off **Code review**. The repository remains in the table and appears as Off. It also stays off if someone later sets **Review runs** on its GitHub organization's row.

Turning off this switch doesn't guarantee zero spend on the repository. A Claude Approvals policy can still start billed reviews there until you change the policy or turn off Approvals. Those reviews fall under Code Review's spend limit.